# Uploads in, outputs out: the two directions of file traffic in a Managed Agents sandbox

A Claude Managed Agents session (the product is in beta, under the header `managed-agents-2026-04-01`) gives its agent a sandbox, and files cross its boundary in both directions through the Files API.

**Inbound.** Delivering a file takes two steps. The file is first stored with the Files API, and the ID that comes back is then named in a session resource, which mounts it for reading and processing. In Python, with `agent` and `environment` already created:

```python
file = client.files.upload(file=Path("data.csv"))

session = client.beta.sessions.create(
    agent=agent.id,
    environment_id=environment.id,
    resources=[
        {"type": "file", "file_id": file.id, "mount_path": "/data.csv"},
    ],
)
```

The mount path is interpreted under the session's uploads directory, so this agent opens `/mnt/session/uploads/data.csv`. C# and Go spell the array `Resources`. One platform differs: on Amazon Bedrock, sessions receive files without the Files API, so the upload step shown here is not how files arrive there.

**Outbound.** Whatever the agent saves under `/mnt/session/outputs/` joins the list of files scoped to that session, and your application downloads it from there. The entry appears shortly after the write finishes, in some cases a few seconds after the session has become idle.

**What stays behind.** A session is a stateful resource, and its transcript persists until you delete it. For that reason Managed Agents is not eligible for zero data retention (ZDR), with a single exception: self-hosted Managed Agents under Legacy ZDR.